Lucía leads a platform team whose repository keeps its instructions for coding agents in a file named AGENTS.md. Her company reaches Claude through Amazon Bedrock, and a sister team uses Microsoft Foundry. She wants to know whether Claude Code will work with that file in both setups, or whether the support depends on how the team connects.

As of Claude Code 2.1.281, both teams are covered. That release changed AGENTS.md support so that it also works on Amazon Bedrock, Google Vertex AI, Microsoft Foundry and LLM gateways. It works as well in sessions where telemetry is disabled. Lucía's practical step is to make sure both teams run version 2.1.281 or later, since that is the release in which these providers and configurations gained the support.